Holding the Claude Console app for Claude Models on Google Cloud (Anthropic managed) to an exact list of scopes is possible in the Google Admin console, provided the list is complete. It must contain these three:

* `openid`
* `email`, whose other spelling is `https://www.googleapis.com/auth/userinfo.email`
* `https://www.googleapis.com/auth/claude.api`

The app can't request anything the administrator leaves off. The **Access to Google data** option that works this way is named **Specific Google data**.